A runner in a Claude Code self-hosted environment, meaning one of the long-lived processes that an organization deploys to pick up sessions, can serve more than one session. Each session still runs in its own checkout. According to Anthropic, this keeps work isolated between developers and between accounts.